Why does one missing website fail loudly in one place and silently in another? A cycling-trip planner on Claude Managed Agents runs in a cloud environment with `limited` networking. Opening a trail authority's page produces an error, yet searching for the same trail succeeds and simply never lists that site.

Both symptoms have one cause: the site's host is not matched by the environment's `allowed_hosts` list. After a change on October 7, 2026, the two web tools treated such hosts differently. A `web_fetch` call returned a `url_not_allowed` error result to the agent, while `web_search` left results from that host out. An empty `allowed_hosts` is the extreme case, in which neither tool returns a page or a search result. Adding the trail authority's host to `allowed_hosts` fixes both tools, and it opens that host to the sandbox too.